An invoice-processing service asks Claude for JSON, then runs a pile of hand-written repair code whenever a field arrives in the wrong shape. Its developer wants a platform feature to replace that code and needs to know whether the choice of cloud matters, since the service runs on Google Cloud Vertex AI today and may move later.

The features to adopt are structured outputs and, for tool calls, strict tool use. Both are generally available on every Claude platform: the first-party Claude API, Claude Platform on AWS, Amazon Bedrock, Vertex AI and Microsoft Foundry. A later move between those platforms would therefore not remove them.

The exception depends on the model family and the organization type. In a CMEK organization, structured outputs and strict tool use are not available for Claude Fable or Claude Mythos models, so the developer checks both before choosing a model.